**Asked the Claude Files API list endpoint for 12 files by ID and got 10 back, with no error. Bug?**

That's the expected behavior. When a list request uses `ids[]` query parameters and an ID doesn't resolve to a file in your workspace, the API leaves that ID out of `data` and returns no error. Two of your twelve IDs didn't resolve there.

Paging won't surface them, because an `ids[]` response is always a single page with `next_page` set to `null`. To identify the missing ones, compare the IDs that came back against the IDs you requested. In Python, with both collected into lists of strings:

```python
missing = set(requested_ids) - set(returned_ids)
```